**Haiku 5.5 long prompts: where do those rates go in gateway.yaml?**

They go inside the Haiku 5.5 row of `pricing.overrides`, the list of per-model rates that the Claude apps gateway's spend meter uses instead of list price. Add a `long_prompt` block to that row with these keys:

- `above_prompt_tokens: 100000`
- `input`
- `output`
- `cache_read`
- `cache_write_5m`
- `cache_write_1h`

The row's ordinary rates stay where they are, and the `long_prompt` block carries the long-prompt rates alongside them. This requires Claude Code v2.1.334 or later, a higher minimum than the v2.1.227 that the `pricing` block itself needs on the gateway server.